An on-call engineer at a solar installer gets a late message: a laptop used to set up Claude's link to the internal scheduling tools has gone missing. He has to decide how serious a response to start.

For an MCP tunnel in Claude Enterprise, the choice depends on what could be exposed:

- **One kind of token**, meaning only the connect token or only the setup token, calls for the leak response.
- **Both tokens, a private key, or an Owner's account** calls for the compromise response.

The heavier cases involve the ingredients of proxy impersonation. Both tokens together let an attacker add a certificate authority (CA). A connect token paired with the private key of the CA or server certificate also yields a trusted proxy. An Owner can create both tokens.

The laptop held the CA's private key, so he starts the compromise response. Possible exposure is enough to trigger it.